A freelance developer named Tunde has just taken on a client whose project is built on Azure. He wants to work with an AI agent on it, and he dreads hunting down a separate connector for each cloud tool that the job might call for. Is there one thing he can add instead of many?

The Azure MCP Server plugin, listed in the Claude marketplace on claude.com, is packaged that way. According to its listing, it offers "All Azure MCP tools in a single server." Here MCP means Model Context Protocol, and the plugin provides MCP integration and tooling for Azure. By the listing's account, then, Tunde needs one server to get the Azure MCP tools. He adds it from the plugin's marketplace page by choosing "Add to Claude."